**Q: I already know the scores from my Claude hillclimb run, since they're in my notes. Is it fine to hardcode them into a summary page for the team?**

No number on a custom results page should be typed by hand. Start by running the report builder, the script that produces `report.html`. After that, have your page's script calculate each figure from the run's files:

- `results.jsonl`
- `_state.json`, for the split and the best variant
- `errors.jsonl`
- `vN/change.*`, the change files in each variant's folder

Order matters because the builder also writes `trajectory/scores.tsv`, the place to get per-case scores. Calculating from these files, and averaging the way the builder does, keeps your page in agreement with `report.html`.